**Many agents, one shared memory: the "desk" pattern**

A long-running agent system can be a single agent with a standing job on a repository, or it can be a group of agents doing parallel work and pooling their findings in shared memory. Anthropic calls the second shape a "desk" in its Claude Managed Agents workshop material. The user simply talks to a coordinating agent, and the server behind a web console handles orchestration. The exercise that builds it, the financial edition for the AI.Engineer World's Fair, is titled "Workshop: staff a research desk with agents" and is found in `research-desk/` of anthropics/cwc-workshops on GitHub.